Whether your Claude Console organization already has access determines how you reach the software for hosting the Claude Managed Agents service yourself. If it does, signing in at https://platform.claude.com and switching to that organization is the step to take. If it doesn't, access to the self-hosted Claude Managed Agents download has to be requested, and the people to contact for that request are your Anthropic account team. Starting a server and running a first session come afterward.